PubMed, the Claude marketplace plugin described as an MCP server for searching biomedical literature and research articles, is listed under six categories. In the order that its page gives them, they are Data, Research, Health and life sciences, Medicine, Papers and articles, and Reference docs.